If a transcript of the latest earnings call has not yet appeared, there are two options: listen to the replay of the webcast, or record a note to wait for the transcript. Where one does exist, it may be on the company's own investor relations site (some companies publish transcripts directly) or on Seeking Alpha, and AlphaStreet and Motley Fool serve as alternatives. Claude receives this list and fallback from the earnings-analysis skill in Anthropic's financial-services GitHub repository, within the earnings-reviewer plugin.